An existing Anthropic commitment can be put toward buying monday, provided the customer already holds one. The purchase goes through the Claude Marketplace, and monday's listing there states the condition directly: "If you have an existing Anthropic commitment, you can apply it here." monday is the AI workspace whose agents, according to that listing, work with Claude models.